**I'm waiting for a stop event to end each content block in my Managed Agents preview, and matching on `content_block_delta`. Neither ever fires. Bug?**

No bug. You are applying the Messages API streaming format, and event deltas in Claude Managed Agents (beta) intentionally use a different one. A previewed `agent.message` consists of one `event_start` and then only `event_delta` events. Content blocks get no start or stop events, and the previewed event has no stop event of its own. The delta's type is `content_delta`, so a match on `content_block_delta` never succeeds.

An accumulator written for the Messages API therefore needs changes. End a preview when the buffered `agent.message` with the same `id` arrives, and close any leftover preview on `span.model_request_end`.